**Q: I have a client review coming up. What would the Claude for Financial Advisors plugin put together for me beforehand?**

The skill for that job is `/pre-meeting`, part of Anthropic's Claude for Financial Advisors plugin for Claude Cowork. It builds a client review prep document with seven parts: a snapshot, relationship signals, open items, a portfolio review, planning topics, an agenda and talking points. Like the plugin's other skills, `/pre-meeting` pulls from whichever third-party connectors are live, and it falls back to paste or upload when one of your systems isn't connected.